**What survives when user publishing is disabled**

Library items and targeted shares both persist when a Claude Team or Enterprise owner halts user publishing: a published skill or plugin leaves the library only when an owner removes it, and anything shared with particular people or groups carries on as before. An unfinished publish does not complete, so the author has to redo it. These are the effects of changing the Publishing setting to "Off".